Two teachers at the same school compare their Claude settings over lunch. Both are on the Pro plan, yet the screens for what Claude remembers from past chats look different, and one wonders whether she needs a more expensive subscription to match her colleague.

Her plan already includes the newer version. Anthropic introduced an improved experience for memory from chats, and it is available on all plans: Free, Pro, Max, Ultra, Team and Enterprise. A small number of users on those plans still have the legacy memory experience, which can explain why two people on the same plan see different screens.

To check, she can open Settings. Settings > Memory, or a "Generate memory from chats" setting under Settings > Your Claude, means the new experience. Memory under Settings > Capabilities, or "Generate memory from chat history," means legacy.